# Review comments on a team's Claude Code onboarding notes

A reviewer compared a team's onboarding notes with Claude Code 2.1.286 (September 30, 2026) and flagged five lines.

> "Run `/hooks` and press Enter three times to view a hook."

Out of date. The release changed `/hooks` to open on a single list of your configured hooks, grouped by event. One Enter shows a hook.

> "In the theme picker or the output style picker, press a number key to choose."

Remove this. Number keys stopped picking a theme or a style in 2.1.286. Add that the theme picker became a scrolling list sized to the terminal, and that the output style picker opens on the current style where it used to open on Default.

> "In VS Code, open a file first so you can open Claude."

This step is unnecessary. The VS Code extension's "✻ Claude Code" status bar item was changed to show in every window. Also mention bookmarks, added in the same release, which save Claude's responses to a Bookmarks side panel.

> "Ask an admin whether a private Slack channel can have a Claude Tag spend limit."

It can. The spend limits page for Claude Tag in admin settings gained an Add channel button, which sets a limit on any channel, including a private one, from the channel ID or Slack link.

> "After a model fallback, assume the context window is unchanged."

Correct this. A fallback can drop the context window from 1M to 200K tokens. The release improved both the model fallback notice and the autocompact-thrashing error to report when that happened.